Nineteen Claude models let a developer trade thoroughness against token use. The five with version 4 IDs are `claude-opus-4-5-20251101`, `claude-opus-4-6`, `claude-sonnet-4-6`, `claude-opus-4-7` and `claude-opus-4-8`. Another is `claude-mythos-preview`. The version 5 IDs are `claude-fable-5`, `claude-mythos-5`, `claude-opus-5`, `claude-sonnet-5`, `claude-fable-5-1`, `claude-mythos-5-1`, `claude-fable-5-2`, `claude-mythos-5-2`, `claude-opus-5-5`, `claude-sonnet-5-5`, `claude-haiku-5-5`, `claude-opus-5-6` and `claude-sonnet-5-6`. The feature they share is the effort parameter, which has stable status on Claude Platform.